Intuit TurboTax is a plugin listed in the Claude marketplace. Its one-line description presents it as a way to "estimate tax refunds and connect with live tax experts." The listing page carries an "Add to Claude" button, and the longer description beneath it says the tools are powered by Intuit TurboTax and cover federal tax estimates, filing options and access to tax professionals.